Kenji volunteers as secretary for a community orchestra and sorts his Gmail with tags such as "Concerts" and "Donors." He asks whether Claude could work with those tags if he connected his account.

Gmail calls these tags labels, and the Gmail connector for Claude provides nine label tools. Three manage the labels themselves: `create_label`, `delete_label` and `list_labels`. Four attach or remove labels, either on a single message or on a whole thread (a conversation of related messages): `label_message`, `label_thread`, `unlabel_message` and `unlabel_thread`. The remaining two are `apply_sensitive_message_label` and `apply_sensitive_thread_label`, again one for messages and one for threads. For Kenji, the connector's tool list in the Claude marketplace therefore covers creating a new label for a concert season, tagging a donor conversation, and removing a tag he no longer wants.